Anthropic's guide "The AI Investment Firm" states an outcome for using Claude in portfolio management and deals. Portfolio managers and deal partners spend the first hour of the day on the top-ranked positions and companies in the morning brief, a one-page ranking of market updates by position size and move. Scenario questions are answered by Claude in the analyst's model.